# Worked example: sizing an Okta rollout of MCP Enterprise-Managed Authorization

A company runs an Okta Identity Engine org and wants employees to reach two MCP servers with their corporate login. Under the Enterprise-Managed Authorization extension, the MCP client asks the identity provider (IdP) for an ID-JAG (Identity Assertion JWT Authorization Grant) and exchanges it for an access token. Okta's feature for this is Cross App Access (XAA), labeled Available for both issuing and accepting.

**Step 1: estimate issuing volume.** Okta SSO for Identity Engine orgs includes issuing, with a ceiling of 250 ID-JAGs per user per resource app per month. Suppose a month has 22 working days.

- A user whose client requests 10 ID-JAGs a day for one resource app totals 220, which fits under the cap.
- A user at 15 a day for one resource app totals 330, which exceeds it. Volume above the cap requires Okta for AI Agents.

**Step 2: pick an acceptor for the internal server.** The team wants Okta on both sides. Okta custom authorization servers accept Okta-issued ID-JAGs through the JWT bearer grant with Okta for AI Agents, so that product belongs in the plan for this server even if issuing stays below 250.

**Step 3: check the vendor's server.** The second MCP server belongs to a supplier that uses Stytch, which is Available for the accepting role. Stytch Connected Apps in B2B projects take an ID-JAG from an external workforce IdP and return a Stytch access token through the JWT bearer grant. In that arrangement Okta is the external IdP that issues, and Stytch is the authorization server that accepts.